**Does upgrading self-hosted Claude Managed Agents invalidate secrets that an older release leaked? And what should I grep our logs for?**

Upgrading doesn't invalidate them. A secret that an earlier release exposed keeps working until you replace it yourself.

One case ends up in logs: if anyone gave the `cma-server-admin` command an environment key where it expected an ID, that key might have been written to the server log. Search your logs for environment keys, which look like this:

```
sk-ant-oat01-...
```

Replace every environment key that the search turns up. You don't need the new release for this cleanup, so you can finish it before you upgrade.